# How to enter helper script paths for macOS and Windows devices

When Claude Desktop 3P is managed through the Enterprise Admin Console, secrets come from helper scripts installed on each device, and the console holds only their paths. A fleet that mixes macOS and Windows needs a separate path per operating system, and each script field handles this differently.

1. **Install the scripts.** Place each one on every device in a folder that only administrators can change. For Windows, pick a location under `C:\Program Files` and note the complete path with its drive letter, such as `C:\Program Files\Corp\cred-helper.cmd`.

2. **Model request credentials.** If a script provides the credential or a header for model requests, choose the **Helper script** credential kind. Type the macOS path into **Helper script** and the Windows path into **Helper script (Windows)**.

3. **MCP server values.** For **Headers helper script**, **Environment helper script**, **Command**, and **Arguments**, the entry's own field takes the Windows value. Next, click **macOS** under **Per operating system** in that entry and fill the identically named field with the whole macOS value. Repeat under **Linux** if you have Linux devices.

4. **OAuth client secrets.** An MCP server entry stores a single path for **Client secret helper script**. Create one entry for macOS and another for Windows.

5. **OpenTelemetry headers.** The **OTLP headers helper script** field, which supplies a header for your OpenTelemetry collector, also accepts just one path. Windows users get their own path through a permission policy, a set of per-group overrides: create one for the group of Windows users and set the field there.